The baseline prose of Claude Opus 4.8 tends to be direct and opinionated, with minimal validation-forward phrasing and sparing use of emoji. A product whose voice is warmer or more conversational can request that voice in the prompt, for instance with the two sentences below.

```text
Use a warm, collaborative tone. Acknowledge the user's framing before answering.
```